Lucia runs cloud operations and relies on a calendar reminder to analyze each new bill, which slips whenever the week gets busy. She wants the report waiting before anyone opens the console.

A scheduled task in Claude Cowork does this. She can ask Claude to set one up or open Scheduled in the sidebar. Using `/cost-anomalies`, the custom skill she saved from an earlier cost analysis, she writes:

```
Set up a scheduled task for every Monday at 7am: if a new month's billing export is in Infra/cloud-cost, run /cost-anomalies against it, write the anomaly report to that month's folder, and put the one-line summary for the infra channel at the top.
```

If that folder is on her computer, the computer must stay on and awake with the Claude desktop app open so Claude can access it.